Approval is part 7, the final heading of the Rebalance Rationale Memo template in Anthropic's Claude for Financial Advisors plugin. It is a table with Role, Name and Date columns, holding one row for the advisor and a second for a reviewer or CCO (chief compliance officer) if one is required. Beneath it, a closing note reads "Retain per firm books-and-records policy (Rule 204-2)."